**Q: I set `forceLoginMethod` to `"claudeai"`. That keeps developers inside our company's organization, right?**

Not by itself. In Claude Code, `forceLoginMethod` restricts the kind of account people log in with, not which organization the account belongs to. To keep developers' claude.ai logins inside one organization, set `forceLoginMethod` in managed settings, the ones your organization deploys, and pair it with `forceLoginOrgUUID`, which names the Anthropic organization that logins must belong to.

```json
{
  "forceLoginMethod": "claudeai",
  "forceLoginOrgUUID": "xxxxxxxx-xxxx-xxxx-xxxx-xxxxxxxxxxxx"
}
```

Location matters. In a settings file that isn't a managed source, Claude Code doesn't check which organization a login belongs to, and a single UUID only pre-selects the organization during login.